A traveler spends twenty minutes comparing flights, connections and seats, opens the airline's chatbot, and is greeted with "How can I help?" as if the browsing never happened. Justin Wexler, President of Netomi, uses this scene to describe the limit of turn-based AI, which waits for a question and tries to complete a task. He argues that a digital experience is a scene that keeps changing, with many signals and decisions happening at once. His summary is "Turn-based AI is task-oriented. Stream-based AI is scene-aware." Netomi's alternative is its stream-based agentic system, which follows the experience as it unfolds and adapts it in real time. In Wexler's telling, the traveler had been showing the airline what mattered the whole time.